Recovery code that serves several Claude model generations has to branch on the model after a Messages API stream is cut off. For Claude 4.6 and later, the text received so far is wrapped in a user message, for example:

```text
Your previous response was interrupted and ended with [previous_response]. Continue from where you left off.
```

For Claude 4.5 and earlier, that text opens a new assistant message instead. Either way the result is the continuation request, a fresh API call whose stream delivers the rest of the answer. Partial tool use and thinking blocks cannot be resumed, and structured outputs or strict tools require discarding the output and resending.